**Q: Suppose my Claude agent never fails. Spend should be spread pretty evenly over tasks then, yes?**

No, the hard tail of a workload absorbs much of the money even when nothing fails. In a 20-problem WideSearch run that Anthropic measured, just two problems carried 43% of the spend, while the cheapest half of the problems accounted for 10%.

Rank your own tasks by cost to see whether they show the same skew. Multimodel strategies on the Claude Platform, which add a second model in a role such as advisor or orchestrator, exist for this shape of workload. They let you spend frontier intelligence on the difficult tail without paying frontier rates for the remaining tasks.